**Which operating system needs no extra packages for the Claude Code sandbox?**

Linux and WSL2 users install bubblewrap and socat before Claude Code can sandbox shell commands, and Windows users have to run Claude Code inside WSL2. The platform with no installation step at all is macOS. There, Bash sandboxing, which restricts the write locations and network connections of Claude's shell commands, works without any added program.